**`fits`: the three conditions inside `resized_size`**

`fits(w, h)` is the test at the start of `resized_size`, a Python helper that computes the size Claude resizes an image to in the Claude API. It rounds each side up to a multiple of 28 before comparing it with `max_edge`, then compares the visual-token count (image cost) with `max_tokens`. When the input passes, the helper returns the original dimensions. Its result is always the size before padding. The opening part of the helper follows.

```python
import math

def resized_size(width, height, max_edge, max_tokens):
    def fits(w, h):
        return (math.ceil(w / 28) * 28 <= max_edge and math.ceil(h / 28) * 28 <= max_edge
                and math.ceil(w / 28) * math.ceil(h / 28) <= max_tokens)
    if fits(width, height):
        return width, height
    # oversized images: search for the largest size that fits
```